A team member laying out a client review document finds the reference after a fund's terms too long for its table cell and asks what can be trimmed. The reference came from CAISey, CAIS's assistant, by way of Anthropic's Claude for Financial Advisors plugin, whose file `providers/cais/ask-caisey.md` sets its form:

```
[CAIS citation cite_0f3a9b27: Harbor Point Credit Fund - Offering Package.pdf, page 12]
```

Claude is told to put such a citation after any value filled from a sentence or row carrying a bracketed number, with every page the citation lists. A value from a sentence with no number carries no citation. A document carrying the citation may shorten the file name, but it never drops CAIS's name, the citation id or the page, because those tell a reader which system to check the value against, and where. Only the file name can be cut.